**curl command to remove a service account from a workspace**

*Just need a curl one-liner for kicking a service account out of a Claude API workspace. What goes in the auth header?*

Call the Delete Service Account Workspace Member endpoint like this:

```bash
curl https://api.anthropic.com/v1/organizations/workspaces/$WORKSPACE_ID/service_accounts/$SERVICE_ACCOUNT_ID \
    -X DELETE \
    -H 'anthropic-version: 2026-10-21' \
    -H "Authorization: Bearer $ANTHROPIC_API_KEY"
```

Despite the variable name, `$ANTHROPIC_API_KEY` must hold an OAuth access token with the `org:admin` scope, obtained from `ant auth login --scope org:admin` or a workload identity federation rule. An Admin API key will not be accepted. Set `$WORKSPACE_ID` and `$SERVICE_ACCOUNT_ID` to the workspace and the service account you want to separate. On the default workspace, an implicit membership persists even though the call returns 200.